One fast mode rate limit serves both Claude Opus 5.6 and Claude Opus 5.5 on any platform where the two models both have fast mode, the option for higher output tokens per second. Fast requests to either model draw on that single limit, so the pair does not get two separate allowances. The sharing is conditional on the platform offering fast mode for both versions.